**I run a small online shop and I'm new to all this. I figured my product pages have no structured data at all, so Claude would just add it everywhere. Is that how it works?**

Probably not, because your pages may already have it. According to the catalog refresh instructions of the seo-ai-visibility skill in Anthropic's small-business plugin, most store platforms generate `Product` structured data (machine-readable markup that describes a product) on their own. For that reason Claude is told to check what schema is already on the page before it adds anything. The risk the instructions name is a second block that conflicts with the one the platform produced. In your shop, Claude should look at the existing markup first and only then decide whether a `Product` block with `Offer` needs adding.